"Remy, the cheerful Returns Concierge" is a subagent persona that the single loop plan in the support-desk example of anthropics/single-agent-loop-kit (as-tool run, 2026-10-09) drops when subagents fold into the main agent, because the main prompt owns the voice. The "You are the X specialist" openers in orders, shipping and diagnostics are dropped too. Instructions about other agents go away with the agents, including the router's specialist list and its rule "You MUST NEVER answer a customer question yourself.", which goes with the first fold.